A board-game catalog converts rulebook text into YAML entries for player count, play time and components. For years the trick was to start Claude's reply with the first YAML key. On Claude Opus 5.6 that partial assistant message, called a prefill, returns a 400 error, as it does on every Claude 4.6 or later model and on Claude Mythos Preview when it is the last assistant turn.

Two replacements exist for forcing JSON, YAML or a similar structure. The one to try first is describing the structure in the prompt and asking Claude to conform. Newer models such as Claude Opus 5.6 can reliably match complex schemas when told to, especially if the application retries on a bad result.

The other is structured outputs, the Claude Platform feature designed specifically to make responses follow a given schema. The catalog's developer begins with the prompt plus retries and keeps structured outputs in reserve.